**What's the `L` doing in `.maxTokens(1024L)`, and what else does a basic Claude request in Java contain?**

The `L` suffix makes 1024 a Java `long` literal, which is the kind of value given to `maxTokens` in the Anthropic Java SDK. A minimal request adds two more builder calls, one for the user's message and one for the model:

```java
import com.anthropic.models.messages.Message;
import com.anthropic.models.messages.MessageCreateParams;
import com.anthropic.models.messages.Model;

MessageCreateParams params = MessageCreateParams.builder()
    .maxTokens(1024L)
    .addUserMessage("Hello, Claude")
    .model(Model.CLAUDE_OPUS_5_6)
    .build();

Message message = client.messages().create(params);
```

Here `client` is an `AnthropicClient`, created for example with `AnthropicOkHttpClient.fromEnv()`. The `create` call sends the request to the Claude API and returns a `Message`. All three imported classes come from the package `com.anthropic.models.messages`.